**Before a workflow run does anything, can I learn which steps it has planned? I'm using Managed Agents from C#.**

Read the `workflow_run.created` event. Claude Managed Agents (in beta) puts it on the session's stream when a workflow run is created, in sessions whose agent has dynamic workflows turned on. It includes `phases`, the phases declared for the run, along with the run's `name`, its `description` and `workflow_run_id`. In C#, as in Go, those fields are `Phases`, `Name`, `Description` and `WorkflowRunID`.

Normally a status event comes after `workflow_run.created`. After an interrupt, though, that status event might not arrive, so record the run when you see the creation event and avoid blocking until a status follows.